A "Use when" clause is the part of an effective Agent Skill `description` that supplies triggers. The description opens with a list of capabilities, and the clause follows with the situations in which Claude should select the Skill. In the PDF processing example below, the capabilities are extracting text and tables, filling forms and merging documents. The triggers are working with PDF files or a user mentioning PDFs, forms or document extraction.

```yaml
description: Extract text and tables from PDF files, fill forms, merge documents. Use when working with PDF files or when the user mentions PDFs, forms, or document extraction.
```